**Work ID or session ID in the lookup URL?**

*My handler for self-hosted Claude Managed Agents sandboxes sees two identifiers on a claimed work item. Which one leads me to the files?*

Use the session ID. It replaces `{session_id}` in `GET /v1/sessions/{session_id}`, and the session that comes back holds the file references in `metadata`. On a work item from the Python SDK poller, `work.data.id` is the session ID and `work.id` is the work item's own ID. Those are the values forwarded into the sandbox as `ANTHROPIC_SESSION_ID` and `ANTHROPIC_WORK_ID`.

The lookup is necessary because the work item omits the metadata. Once your spawn script or `--on-work` handler has the references, such as an S3 path, it stages the files into the working directory before any tool runs. Managed Agents is in beta.